# Three kinds of latency lever on the Claude API

A latency lever is any change to a request, a prompt or an application that can shorten the time a user waits for Claude. Levers are usefully grouped by what they put at risk, and there are three groups.

**Request and display settings** come first: prompt caching, streaming and thinking display. Their aim is to shorten the wait, or at least the part of the wait that anyone sees, while leaving the model's abilities as they were.

**Loop and output changes** form the second group. Reducing input tokens, altering the agent loop and reducing output tokens all belong here. They change what the model sees or what it writes.

**Tradeoffs** are the third group: fast mode, effort, model choice, turning thinking off, and limits on the longest task. Each pays for seconds with something else, namely dollars, capability or answers.

The groups also supply a default testing sequence. If neither the stated requirements nor the workload's latency profile dictates an order, test request and display settings first, loop and output changes second, and tradeoffs last. That sequence begins with changes meant to leave capability alone and ends with changes that openly give something up.

All three groups go through the eval, the set of test tasks used to check the application's results. Caching, streaming and thinking display are included even though they are intended to preserve capability. The eval also breaks ties: when general advice about a feature points one way and a specific latency method points another, note the disagreement and let the measured result choose.